A faculty mentor advises two students who were both drawn to the same idea, a T cell engineered to supply GLP-1 (glucagon-like peptide-1) continuously. They ask her which half of the idea is the correct one to keep. The Parameter Fixation Strategy in the scientific-problem-selection skill of Anthropic's Bio-Research plugin studies this project and gives no universal answer. Its key insight is that which parameter (project-defining choice) to fix depends on the scientist's own interests and the lab's expertise. Fixing GLP-1 delivery best suits a trainee in a metabolism lab who cares about GLP-1, and fixing the engineered T cell best suits one in an immunology or cell engineering lab. The skill says both can lead to great projects, but they are different projects.